A project coordinator at a construction firm uses AI every day but has no method. Some days he hands over whole tasks, and other days he rewrites everything himself. He keeps a sticky note of personal rules that keeps changing, and he would prefer an established structure for working with AI.

"AI Fluency: Framework and foundations" on Claude Academy provides one. It teaches people to collaborate with AI effectively, efficiently, ethically, and safely, and it organizes that teaching around the 4D framework. The four Ds are Delegation, Description, Discernment, and Diligence. He will find it in Claude Academy's AI Fluency collection, listed under "Start here". The same collection includes a companion tutorial, "The 4 Ds of AI Fluency — Behavioral Indicators", with specific tactics to try in day-to-day work.